The exam-forecast skill in the claude-for-legal law-student plugin regards exams from the same professor as its highest-signal input. If the uploaded past exams carry a professor's name, it uses that name to match patterns. If they do not, it matches on subject and structure instead. The skill tells Claude not to ask the user to type in the professor's name and to rely on what is in the materials. A user who volunteers the name in conversation is fine, but Claude is not to prompt for it.